Emptying a Claude organization's IP allowlist through the beta Admin API fails while the allowlist is on, with 400 `ip_allowlist_cannot_remove_last_range`. Either leave one range or first turn the allowlist off in settings. In the same state, dropping your own address yields 400 `ip_allowlist_would_lock_out`, fixed by adding a range that covers the returned `current_ip`. Calling from an address outside the list yields 403 `ip_not_in_allowed_range`; use a listed address, or try later if you just added the range. To tell these failures apart, read `error.details.error_code`, with related fields next to it in `error.details`.